**Review notes on a help-desk article about Claude for Outlook**

Four statements in a draft article about the Claude for M365 Outlook add-in need correction.

> "Your writing style follows you to a new laptop."

It does not. The style guide, draft preferences, and scratchpad are not synced between devices, and no server backs them up. The scratchpad does travel with every message the user sends in Outlook, but that is not a backup. Users can delete this data from the device, with exceptions; anything already sent to the model endpoint cannot be deleted that way.

> "Everyone can rebuild the guide in one click."

Setup asks about learning the style only if Claude can already reach the mailbox. The "Learn my writing style" button under Writing style in Settings appears wherever the add-in has a per-user key to mark the guide with. It first states what Claude will read, and the read waits for confirmation, on repeat runs as well.

> "When learning draft preferences is turned off, the learned data is cleared."

Edits to drafts and draft preferences already on the device stay there, and so does the summary in the Instructions field. Tell users that they can delete the summary in Settings.

> "Feel free to tidy the summary block."

Add a warning. The add-in writes the summary as one line between two marker lines, and while learning is off, chat requests skip a summary that keeps this form. Editing those lines may make it unrecognizable, and the add-in then sends it along with the other Instructions text.